# How to move a Claude Code plugin from `claude-community` to its claude.ai copy

The community plugin marketplace for Claude Code, `claude-community`, hosted in `anthropics/claude-plugins-community` on GitHub, is deprecated. Plugins that came from it may stop loading. The steps below apply if you sign in to Claude Code with a claude.ai account and the plugin has a copy on claude.ai.

The catalog on claude.ai is Anthropic's directory, which is separate from the Claude Code marketplaces. A plugin that you add from the directory reaches Claude Code through account sync, and this migration relies on that route.

**Step 1: add the plugin to your account.** Go to claude.ai/plugins and add it, then start Claude Code again. Claude Code downloads the plugin in the background.

**Step 2: check that it arrived.** In your shell, run:

```
claude plugin list
```

Look under `Synced from claude.ai` for an entry of the form `<plugin>@synced`. The entry can appear as not loaded at this stage, and it can stay that way until the community copy is disabled.

**Step 3: turn off the community copy.** Still in your shell, run:

```
claude plugin disable <plugin>@claude-community
```

Your next session then loads the claude.ai copy. If the plugin was installed at project scope, run the command inside the project and add `--scope local`, which disables it for you alone:

```
claude plugin disable <plugin>@claude-community --scope local
```